**Q: Checking my understanding: with the Zoom Commerce write scope, a partner app can create a quote, preview it and submit it for provisioning?**

Correct. The classic OAuth scope `zoom_commerce:write:admin`, described as "Zoom Commerce API write access for account admin" in the scopes reference of the Zoom plugin in Anthropic's knowledge-work-plugins repository, covers creating and updating a subscription quote, previewing delta quote metrics and subscriptions, and submitting the quote for provisioning. It goes beyond quotes as well. The same scope is associated with creating a subscription order and previewing delta order metrics, creating and updating deal registrations, creating an end customer account, adding contacts to an existing end customer or your own account, and uploading a PDF attachment in the context of a deal registration or quote.